An indie developer making a weekend-trip app wants day-by-day plans that contain real bookable items and that remember how many nights the traveler intends to stay. He searches Anthropic's anthropics/commerce-agents repository for a pattern to study.

The ACME Travel example handles this in `api/itinerary.py`, which registers `present_itinerary`, the tool that lays out a trip by day. Two details matter for his app. Each day is filled from products the session has seen, so the plan draws on items that already came up in that session. The night structure is recorded through `note_trip_plan`. That record connects planning to booking, because in the example's storefront backend a stay's first `add_to_cart` books the itinerary's planned nights. To watch it work, he can ask the storefront to plan a long weekend in Lisbon and lay it out day by day.